**What to watch in your logs after requiring customer tokens**

Logs are the place to catch refused billing requests after you turn off operator-only authentication, the Linked billing default that lets the operator service account bill without a customer's access token. Looking at the customer won't reveal the failures, since they go on showing as **Linked** while requests to bill them from the service account alone are rejected. In this Claude Platform OAuth beta feature, the error to monitor is `403 user_profile_not_billable`.